**Q: I paid for a Claude plan and barely touched it this month. Surely I can just get my money back whenever I ask?**

Not as a general rule. Payments for paid Claude plans are non-refundable by default. There are three exceptions: a refund that Anthropic's Consumer Terms of Service expressly provide for, a refund that the law requires, and cases of fraud. Light use of the plan is not listed as an exception on its own, so your payment has to fall under one of those three categories. If you think it does, you can check your eligibility by choosing "Claude Refund Request" in the support messenger, which you reach from the "Help" menu in your Claude account.